**Our support bot keeps giving stale answers about recent product news. What on Claude Platform fixes that?**

*It only knows what the model learned in training. Users also want to see where an answer came from.*

Give it the web search tool. It is a stable Claude API tool that connects Claude directly to real-time web content, so a supported model such as Claude Opus 5.6 (`claude-opus-5-6`) can answer with up-to-date information from beyond its knowledge cutoff, the point where its training data ends. The tool covers your second requirement too: the response carries citations for the sources drawn from the search results. In the Messages API you add the tool to the request's `tools` list:

```python
tools=[{"type": "web_search_20250305", "name": "web_search"}]
```